A legal-memo drafting product still uses a prompt full of step-by-step instructions added to coax an older Claude model. When the developer tests current models with that prompt, the newer model ranks lower than expected and the cost per memo goes up.

The old instructions may be the cause. They are legacy scaffolding, and newer Claude models follow such scaffolding more literally than older ones did. A model swap judged under a dated prompt can therefore mis-rank the models, and it can even add cost.

The ranking should be set aside. The developer should audit the prompt for dated content, check request parameters against the current Claude API surface, and then rerun the memo eval on each candidate model. Only measurements taken after that audit are worth keeping in a cost-reduction search.